# Runbook: raising log verbosity in the Anthropic TypeScript SDK during an investigation

Follow these steps when a service that calls the Claude API misbehaves and you want to see its HTTP traffic.

**Step 1: Find the level in effect.** Look for `logLevel` in the client constructor, then for the `ANTHROPIC_LOG` environment variable. The constructor option takes precedence, so changing the variable has no effect while `logLevel` is set. When neither is present, the SDK runs at `'warn'`.

**Step 2: Pick a level.**

| Level | Messages shown |
|---|---|
| `'off'` | None |
| `'error'` | Errors |
| `'warn'` (default) | Warnings and errors |
| `'info'` | Info messages, warnings and errors |
| `'debug'` | Debug messages plus everything in `'info'` |

**Step 3: Check what the requests contain.** HTTP requests and responses appear at `'debug'`, with headers and most bodies. Redaction is limited to some authentication-related headers, `authorization` and `x-api-key` among them. Sensitive data inside a request or response body might be visible to anyone who reads the output.

**Step 4: Turn it on.**

```typescript
const client = new Anthropic({
  logLevel: "debug" // overrides ANTHROPIC_LOG
});
```

**Step 5: Interpret missing bodies correctly.** Three kinds of body stay out of the log even at `'debug'`:

* The body of a file upload or download.
* The body of an error response that the SDK goes on to retry.
* A streamed response. An event that the SDK can't parse is the one exception and is logged.

A request that hit a retried error and then succeeded therefore leaves no error body to read.

**Step 6: Restore the earlier setting.** Remove the `logLevel` option or set it back to its previous value. Once it's removed, `ANTHROPIC_LOG` applies again if it's set.